An engineer on a real-estate research assistant wants to experiment with how its second-opinion model is configured. Her plan is a live settings flag that takes effect at once, even in chats already under way.

With the Claude API advisor tool (beta `advisor-tool-2026-03-01`), which lets the request's model consult another model, that plan is risky. Altering the tool's `model` or `caching`, or removing it, invalidates thinking blocks already in the history. On Claude Opus 5.6, Claude Sonnet 5.6, Claude Fable 5.2 and Claude Mythos 5.2, the history-editing check is enforced for every account and can turn that edit into a 400.

The recommended practice is to set the advisor's `caching` once and to change or remove the advisor only in new conversations. She can store the advisor definition with each chat at creation and read the flag only when a chat begins.